Amara is building a study assistant for nursing students. Some messages ask it to save a note and others are ordinary questions, so her Python code must tell whether Claude wants a function run or has simply answered.

The Claude API's Messages response signals this with `stop_reason`. The Claude Cookbook's Pydantic tool use recipe (April 12, 2024), using the Python SDK and `claude-opus-5-5`, branches on the `message` returned by `client.messages.create`:

```python
if message.stop_reason == "tool_use":
    tool_use = next(block for block in message.content if block.type == "tool_use")
    tool_name = tool_use.name
    tool_input = tool_use.input
else:
    response = message
```

The `next(...)` call picks the first `tool_use` content block, which need not come first in the content: a text block preceded it in the recipe's test run. `name` identifies the tool, `input` holds its arguments, and `tool_use.id` labels the result sent back. With any other stop reason, the first message serves as the final response.